**Questions and answers on the Whimsical plugin for Claude**

*What is it, and where is it listed?*
Whimsical appears as a plugin in the Claude marketplace on claude.com. With it, a user can create and edit flowcharts, mind maps, wireframes, and other diagrams and docs from Claude.

*Does it require a paid account?*
No. The user connects with a Whimsical account, and the listing states, "A free account is supported."

*Which kinds of visuals can it produce?*
Wireframes and interactive UI designs are on the list, together with mind maps, architecture diagrams, sequence diagrams and flowcharts.

*What uses does the listing suggest?*
It names three. A user can brainstorm with sticky notes, map team processes, or take a technical discussion and turn it into an implementation plan that has diagrams embedded directly in the document.

*How many tools does the plugin have?*
The listing names 24. In the order given, they are `search`, `fetch`, `get_resources`, `how_to`, `create_resource`, `add_board_content`, `edit_board`, `edit_doc`, `edit_mindmap`, `edit_sequence_diagram`, `edit_flowchart`, `edit_wireframe`, `layout_flowchart`, `arrange_objects`, `copy_resource`, `move_resource`, `update_resource`, `delete_resource`, `get_comments`, `edit_comment`, `get_history`, `get_user_view`, `send_feedback` and `upload_attachments`.

*Does every kind of visual have a tool named after it?*
Four of the six do. Flowcharts, sequence diagrams, mind maps and wireframes appear in tool names, while architecture diagrams and interactive UI designs are mentioned in the description but in none of the 24 names.